**Q: No model menu in Claude for Outlook, but replies still come through. Which model is answering?**

Most likely Claude Opus 4.7. On Foundry direct, or on an LLM gateway using the default `gateway_api_format: anthropic`, the menu is missing when the connection offers no model under an ID that Outlook accepts. With no accepted ID to offer, Claude for Outlook usually sends each message to `claude-opus-4-7`.

If your gateway or Microsoft Foundry resource serves Claude Opus 4.7 under that ID, messages work without the menu, which matches what you're seeing. If it refuses that ID, messages fail, and the error in the chat pane depends on the HTTP status it returns. On a failed message, Copy error details includes a `model` line with the ID that Outlook sent.